Nothing about holding a token for the Claude API audience distinguishes one Azure workload from another, since each identity in the Microsoft Entra tenant may request one. A Workload Identity Federation rule that names no particular caller, or that puts a wildcard or GUID fragment in `subject_prefix`, ends up authorizing all of the tenant's service principals and managed identities. Restricting Claude API access to the intended workload requires a match on an identity claim: `oid`, the object ID, or the client ID claim `azp` (`appid` in v1.0 tokens).